**There's a `"limit": 10` in a tool search call that I never configured. What is it, and what values are valid?**

Claude put it there. When Claude calls the tool search tool on the Claude API (available on Claude 4.5 and later models), the call's `input` may carry an optional `limit` that caps how many matching tools the search returns:

```json
{
  "type": "server_tool_use",
  "id": "srvtoolu_01ABC123",
  "name": "tool_search_tool_regex",
  "input": { "pattern": "weather", "limit": 10 }
}
```

This regex search for `weather` brings back at most 10 tools. The value is an integer from 1 to 10,000. When `limit` is absent, the default of 5 applies. It is a ceiling, so a search with fewer matches returns fewer tools.